Finding the deploy command hard to read, an engineer at a wedding planning app swapped a long string of characters in the stack's name for something friendlier. CloudFormation then rejected the deploy.

The stack creates the Amazon S3 bucket, KMS key, and IAM roles for customer-owned storage, the Enterprise Frontier Safeguards (EFS, beta) option that keeps a Claude workspace's Sealed Safety Data in your own cloud account. Its template accepts one name only:

```
anthropic-storage-<RoleDigest>
```

`RoleDigest` is a 20-character value specific to the setup, and it also appears in the names of the IAM roles. The engineer has nothing to generate or look up, because the value is already in the deploy command that the Claude Console's **Connect storage** dialog provides. The fix is to run that command as shown, with the original stack name.